Rashid Suleiman handles export bookings at a small logistics office, and he already does much of his drafting and planning in Claude. He wants to know whether he can check what it costs to fly a pallet abroad, and see where a consignment is, without leaving that conversation.

CargoAi answers this. It is listed in the Claude marketplace at claude.com/marketplace/plugins/cargoai, under the tagline "Instant air cargo rates, quotes & tracking". The listing says that users can browse rates and track air cargo directly from Claude, which covers both of Rashid's needs: the price of moving goods by air and the status of cargo already on its way.

To start, Rashid opens the CargoAi page in the Claude marketplace and selects "Add to Claude", which opens in a new tab.